Claude Sonnet 5.5 runs around 20% cheaper on most agentic work, according to Anthropic, after its cache read price was halved from $0.20 to $0.10 per million tokens. Anthropic's explanation is that long agent conversations read from the prompt cache on every turn, so the lower charge for those reads applies repeatedly over the course of a conversation. The 20% figure is approximate, and Anthropic states it for most agentic work, not for every workload.